**`ModelInfo` capability fields (TypeScript Agent SDK)**

`ModelInfo`, the TypeScript Agent SDK type for an available model, has five optional fields about capabilities. `supportsEffort` says whether the model supports effort levels, and `supportedEffortLevels` lists the levels it accepts. `supportsAdaptiveThinking` covers adaptive thinking, where Claude decides when and how much to think. `supportsFastMode` and `supportsAutoMode` indicate support for fast mode and auto mode.

```typescript
supportsEffort?: boolean;
supportedEffortLevels?: ("low" | "medium" | "high" | "xhigh" | "max")[];
supportsAdaptiveThinking?: boolean;
supportsFastMode?: boolean;
supportsAutoMode?: boolean;
```